`KeyError: 'coordinate'` shows up in the logs of a marina's berth-booking automation, a Python service in which Claude Sonnet 5.5 operates a desktop reservations program. The developer had assumed that every click request includes a position.

In the computer use tool (`computer_toolset_20260801`), `coordinate` is optional on the `left_click` member. When it is absent, the click belongs wherever the cursor currently sits. Reading the field with `.get` yields `None` in that case, and the click function branches on it. The `type` member's text is read directly by key:

```python
def click(coordinate=None):
    if coordinate is None:
        return "clicked at current cursor"
    x, y = coordinate
    return f"clicked at ({x}, {y})"

def type_text(text):
    return f"typed: {text}"

def handle_computer_action(name, tool_input):
    match name:
        case "left_click":
            return click(tool_input.get("coordinate"))
        case "type":
            return type_text(tool_input["text"])
    raise ValueError(f"Unknown or unimplemented member: {name}")
```

These two functions only return confirmation strings; the marina's versions also perform the action.